# What is left in `messages` when a Claude async tool loop is interrupted

An application that saves its conversation and resends it later needs a valid history even after an abrupt stop. Anthropic's Python program for async tools on the Claude Messages API handles three interruptions. In each, assume that the last message is a `user` message with a running result for `run_tests`, meaning the tests are still working in the background.

**An error during a hold.** Claude called only `wait`, and the program was holding that call unanswered when an exception occurred. The response isn't in `messages` yet, because storage is the last step of the pass, after the hold and after each call has a result:

```python
add_response(response.content)
add_results([*first_results, *late_results])
```

The history therefore contains no unanswered `wait` call.

**An early stop.** The response came back with a `stop_reason` other than `tool_use` or `end_turn`, for example `max_tokens`. The program prints `Claude stopped early: max_tokens`, returns, and discards that response.

**An empty response.** `add_response` ignores empty content, so nothing is stored. This case doesn't by itself end the loop.

All three leave the same shape: tool results with no response from Claude after them. The next results can't simply be appended as another message. They are merged into the existing `user` message, and a newer result for a call takes the place of the older one. After the first two interruptions, the cleanup code writes a `failed` result for the stopped test run, and it overwrites the running result. After an empty response, the finished test summary overwrites it. A fresh `user` message is created only when a stored response follows the previous results.